**Q: My understanding is that since AMG Capital the FTC can't get monetary relief through §13(b). Is that how claude-for-legal's currency watch describes it?**

That matches. The Product Legal Currency Watch, which ships in the product-legal plugin of Anthropic's claude-for-legal repository as `references/currency-watch.md`, says that under AMG Capital (2021), §13(b) does not authorize monetary relief. According to the file, the FTC must instead use §19 or administrative process. It adds that this "Changes the settlement calculus." The entry is part of the file's group on FTC §5 and dark patterns, one of four areas of product and consumer protection law that it tracks, and it was last verified on 2026-05-10.